Every network call in a payroll-questions chatbot is wrapped in a generic retry-with-backoff helper. A developer adding credential renewal for each employer is about to wrap that call the same way, so that failures heal themselves.

The refresh request in Linked billing, part of Claude Platform OAuth (a Beta Service), shouldn't get that treatment. It trades a customer's refresh token for new tokens at `auth.claude.com`, and a failed attempt can't be repeated blindly. Some retries end the customer's connection: a refresh token works once, with a single repeat allowed within 30 seconds, and sending it later than that after its first use forces the employer to be linked again. Other failures call for a wider response, pausing refreshes for every customer.

The developer therefore leaves the helper off, disables automatic retries, and decides from the kind of failure whether the token should be sent again.